# Troubleshooting: a scheduled deployment recorded a failed run

A scheduled deployment in Claude Managed Agents (beta) writes a deployment run for each attempt to start a session. List the failed ones with the Python SDK, then match the error type below.

```python
for run in client.beta.deployment_runs.list(
    deployment_id=deployment.id,
    has_error=True,
):
    print(run.created_at, run.error.type, run.error.message)
```

**`session_rate_limited_error`.** Session creation hit a rate limit. The failure is logged at once with no retry, and the next attempt comes at the following scheduled occurrence. This error concerns creating the session; a session handles rate limits on its own underlying API calls.

**`agent_archived_error`.** The agent refers to a subagent that has been archived. The trigger that discovered this also paused the deployment.

**`environment_archived_error` and similar unrecoverable errors.** An archived environment or vault prevents session creation. The trigger logs the failure and pauses the deployment.

**`unknown_error`.** Check for a retired model in the deployment's agent version, in its advisor, or in any agent that it lists. That condition produces this error type and a pause.

**`session_creation_rejected_error`.** If async tools are enabled on the deployment, this run's session may have been unable to use them. No pause follows in that case. When the failure repeats, update the deployment with `async_tools` set to `{"type": "disabled"}`. On Claude Platform on AWS, a retired model also yields this error, and the deployment stays active.

For a deployment paused by a failure, read `paused_reason.error.type`. It carries the same value as the failed run's `error.type`.